**Q: A vendor offers their MCP server both as an npm package and as a hosted URL. Which one?**

If the Model Context Protocol server needs none of your files, local tools or local network, choose the hosted one and don't install anything. A remote server offered over the Streamable HTTP transport has three advantages. It executes no code on your machine, it authenticates through the protocol's authorization flow so no token sits in a local config file, and fixes are applied in a single place. Risk doesn't vanish, though. The remote server falls under the protocol threat model (OAuth flows, token handling, confused deputy attacks) in place of the local-machine one. A local process remains the right call for capabilities that only exist locally, and then the local precautions apply in full.